A cache read on the Claude API, meaning input tokens read from the prompt cache, is billed at a fraction of the base input rate. That fraction is not the same for every model, so there is no universal cache-read figure. Any cost calculation that includes cached reads needs the value for the specific model in use, looked up on Anthropic's pricing page.